A teacher experimenting with a Slack assistant for her department starts the server and it stops with `FATAL: no agent or environment ID`. She is using the Slack bridge for Claude Managed Agents from Anthropic's claude-quickstarts repository, which reads both IDs at startup from `claude-lock.json`, expected beside `package.json`.

There are three ways to end up here. `ant apply agents environments` may not have run in this directory yet, so the lockfile doesn't exist. It may have stopped partway, leaving the lockfile without one of the two IDs. Or she ran it from another directory, and the lockfile was written there. The fix is the same each time:

```bash
cd managed-agents/slack
ant apply agents environments
```

If the earlier run stopped partway, she should read the error that this run reports.